User profiles, Claude Platform's per-end-customer records, live in the organization that serves your end customers. Using Claude through a cloud platform shifts the decision: that platform determines which organization holds your profiles and how you send their IDs, so check this before creating the first one. Whether your own usage needs an organization of its own is a question for your account team, or for Anthropic support if you don't have an account team.